**Where waiting messages and new sessions appear in VS Code with Claude Code**

A message sent in the VS Code extension while Claude is still busy stays at the bottom of the conversation until Claude begins on it. That placement was introduced by Claude Code 2.1.275 on September 17, 2026. The release also helped users who prefer the sidebar: starting a session from a Claude editor tab stopped producing another tab every time. Choosing New session opened the sidebar when Preferred Location was set to Sidebar.